When a new model is released, a scientist with a personal, repeatable benchmark can tell within minutes whether it does their tasks better. Public scores reveal little about that, in the view of Claude Academy's course for life scientists. The course also has learners settle ahead of time how they will act once AI does improve at those tasks. Building this benchmark is the outcome of "Set benchmarks for the progress that matters to you," a section of AI Fluency for Scientists (beta).